Why has nothing changed for our phishing-analysis browser extension since the link went through? The developer asking this had assumed that a linked cloud account, meaning an AWS account, Google Cloud project, or Azure subscription proved to be under the organization's administration, would unlock Anthropic's programs. The link only shows Anthropic whose account it is. Three other things decide whether a program works there. The organization must be approved for each program separately, through the Verification Portal. Some programs have access levels to turn on account by account; for the Cyber Verification Program, that is done under **Access on linked accounts** on the program's page. And the platform itself must offer the program, since linking can't add it where it isn't available. The Claude Help Center lists the platforms that offer the Cyber Verification Program.